**Why a pair-programming partner could still approve**

Lena's team bars authors from approving their own work, yet her pairing partner approved a pull request that they wrote together. Her Claude Approvals rule in `.claude/approvals.yml` used `"!pr/authors"` in its `seats` set, the list of who can count as an approver, and it worked as designed.

That item excludes only the known authors: accounts that GitHub names as having written a commit, pushed a commit, or opened the pull request. Her partner appeared only in a `Co-authored-by` line, and such a person can still approve. So can someone whose agent wrote and pushed the commits and opened the pull request under another account. On a fork's pull request there is one more gap, since Approvals can miss who pushed.

To keep a particular account out, Lena can list its login with `"!"` in the same set.